`claude_code_self_hosted_runner_hook_no_verdict_total{tier,reason,call_refused}` counts `PreToolUse` hook runs that failed without deciding a tool call. The Claude Code self-hosted runner, which executes cloud sessions on your hosts, serves this Prometheus series with v2.1.345 or later on both the runner and the session child process. The `reason` label gives a cause such as `timed_out`, `tier` is `managed` for hooks from managed settings, and `call_refused` is `true` when the failure blocked the call. Self-hosted environments are in public beta on Team and Enterprise plans.